When a save fails, a frontend developer wants to show the user a readable message and needs to know where in the reply to find it. In Canopy, the JIRA-like app specified by the build plan in Anthropic's archived `riv2025-long-horizon-coding-agent-demo` repository, the shape is set by `ErrorResponseSchema`, a Zod schema in `shared/src/schemas/common.ts`:

```typescript
export const ErrorResponseSchema = z.object({
  error: z.object({
    code: z.string(),
    message: z.string(),
    details: z.record(z.unknown()).optional(),
  }),
});
```

Everything is nested under a single `error` object, so the text is at `error.message` rather than at the top level. Both `code` and `message` are required strings. The `details` field is optional and typed as `z.record(z.unknown())`, a record whose values can be anything, so the developer's code has to cope with its absence. The plan also states that errors use standard HTTP status codes.